**Hooking an app up to what an Ankra organisation already runs**

When an Ankra organisation already has a Harbor container registry, a LiteLLM or vLLM gateway for language models, a database or an object store, an application may need to be wired to those services and to the secrets kept there. The Ankra plugin, listed in the Claude marketplace for Kubernetes on Ankra, provides an agent skill for making that connection: `ankra-app-integrations`.